The bring-clients-back component belongs to Beauty Salon CRM by MakeBox, a plugin in the Claude marketplace. It looks for two kinds of salon clients: those who are due for their next visit and those who have not been in for a long time. For each of them it writes a short message. Nothing is sent automatically, since a message goes out only after approval.